Priya is building a Windows desktop app that joins Zoom meetings and saves them to the local disk, and she needs to know which objects to fetch before any recording call will work. The Windows Meeting SDK local recording example in the partner-built Zoom plugin (anthropics/knowledge-work-plugins) does this setup in `initializeRecording(IMeetingService* meetingService)`.

```cpp
g_recordController = meetingService->GetMeetingRecordingController();
if (!g_recordController) {
    std::cerr << "Failed to get recording controller" << std::endl;
    return;
}
g_participantsController = meetingService->GetMeetingParticipantsController();
```

The first call returns the `IMeetingRecordingController`, the interface that provides local recording. If the pointer is null, the function prints an error and returns. The second call returns the `IMeetingParticipantsController`, which the example needs for permission checks. Both pointers are stored in global variables so that later functions can use them.